Create-only, fixed and per-turn are the three groups of request fields in a message thread, a beta Claude Messages API feature that holds a conversation on the server briefly. Create-only covers `system` and `tools`, with any `cache_control` placed on them, sent on the request that opens the thread. Fixed fields, such as `model`, `thinking` and `tool_choice`, keep one value for the thread's whole life. Per-turn fields include `max_tokens`, `stop_sequences`, `stream`, `metadata` and `service_tier`. A field outside the first two groups may vary per turn, although `fallbacks` is a special edge case.